A greeting-card publisher has been accused in one letter of both borrowing a logo and copying an illustration, and its counsel asks what standard applies to each charge. The cease-desist skill in Anthropic's ip-legal plugin (claude-for-legal repository) treats them separately when triaging an incoming cease-and-desist letter.

According to the skill, trademark likelihood of confusion turns on multi-factor tests (Polaroid, AMF, Sleekcraft) that depend on the circuit, so Claude is told to mark the forum's test `[SME VERIFY]`, a flag for expert verification. A copyright claim turns on access plus substantial similarity. Claude also flags where the claim looks weakest, along with date issues on the face of the letter: laches, statute of limitations, and registration timing for US copyright statutory damages. The result is a structured read, not a legal opinion.